Access to one state's Medicaid documents varies by type, as recorded in `state-policy/STATES.md`, the checklist of the fraud-detection skill in Anthropic's healthcare plugin. Four legacy TCMIS manuals are behind an ASP dropdown. Chapter 1200-13 of the Rules, stored on tnsosfiles (S3), answers with HTTP 403. About 47 short policy PDFs, by contrast, download with the curl command-line client. The program is Tennessee's TennCare, which the checklist calls fully managed-care.